**Claiming and migrating accounts on a domain (Claude Enterprise)**

Claiming and migrating accounts is how an organization on a Claude Enterprise plan closes every personal Claude account on its domain. Enabling single sign-on (SSO) does not close these accounts. After SSO is turned on, users who are added to the SSO application keep their existing Free, Pro, Team, Max or Ultra accounts and can toggle between those and the organization's account. Claim and migrate applies to all personal accounts on the domain, not just one person's.